The tau2-bench sweep runner in Anthropic's eval-audit-and-sweep skill addresses models through LiteLLM in the form `anthropic/claude-<id>`. While the agent configuration changes from cell to cell, the user simulator stays the same in all of them. Inside tau2, concurrency is set to 10:

```
--user-llm anthropic/claude-haiku-4-5
--max-concurrency 10
```

On top of that, the sweep script starts every cell of every trial as a parallel subprocess.